A 503 carrying `authorization_check_unavailable` in `error.details.error_code` tells you that Anthropic's approval for External Storage (customer-owned storage, Enterprise Frontier Safeguards beta) couldn't be checked just then. The response includes a `Retry-After` header: pause for that many seconds and send the identical request. Attaching a bucket through the Admin API isn't the only source of this code. Registering or activating a bucket can produce it, as they can `grant_required`, and because no workspace is involved in those steps, the message refers to the organization's approval.